An organization that manages Claude Desktop on third-party (3P) through the Enterprise Admin Console can enable scans of user-added skills and plugins for the whole organization, and a group's permission policy can override that choice for one group. Users don't need to relaunch, because changes apply at the app's next configuration check. The organization-wide control is in **Organization settings**, on the **Capabilities** page under **Desktop 3P**, in the **General restrictions** section. Its name is **Skill and plugin security scanning**, and the administrator confirms it with **Save changes**.